On a ferry operator's rebooking desk, a proxy occasionally cuts long connections. Most cuts are harmless, but a few rebookings hang forever even though the client reconnects at once.

This is the dropped-stream deadlock in Claude Managed Agents. The client disconnects while an `agent.tool_use`, `agent.mcp_tool_use` or `agent.custom_tool_use` event is unresolved. The session idles, waiting for an answer. The client reconnects, but the SSE (server-sent events) stream has no replay, so the client never resolves the call.

Run the same routine on every connect and every reconnect, before doing anything else:

```
1. Open   GET /v1/sessions/{id}/events/stream
2. Fetch  GET /v1/sessions/{id}/events
3. Dedupe by event ID
4. Proceed
```

The fetched list brings back the missed call. The client then answers it with `user.tool_confirmation` (for a call whose `evaluated_permission` is `ask`) or `user.custom_tool_result` (for a custom tool's call).